**Q: Can I finish a whole Claude Academy lesson inside the card in chat, including exercises, videos, and quizzes?**

Only partly. The card is the interactive view that the Claude Academy connector shows in apps that support it. Most exercises run there when you use Claude in a recent version of the desktop app or of Chrome on a computer. Where an exercise can't run, the card links to it on the Academy site. Be aware that whatever you type in an exercise clears when you change lessons or close the card. Four things happen outside the card: watching videos, taking quizzes, taking quick checks, and reading members-only lessons.